Full transcripts of all-day conference recordings come back from an MCP tool that a note-taking agent calls. Fearing a flooded context, the developer trims each result to its first few pages, and the agent never sees the afternoon sessions.

Claude Managed Agents handles oversized results without that trimming. Starting May 19, 2026, outputs from `agent_toolset` and MCP tools that exceeded 100k characters (about 25k tokens) were automatically spilled to a file in the sandbox, the environment where the agent's tools run. The model received a truncated preview along with the file path, and it could read the full content from that file. The developer can let the MCP tool return the whole transcript. One that passes the 100k-character threshold lands in a sandbox file, where the afternoon talks remain available to the agent.